**My key only has access to one workspace, so leaving it in the release build of my iPhone app is low risk, right?**

No. Anyone can pull a Developer API key out of a shipped app and make requests with it, and those requests are billed to your account. A key scoped to one workspace is simply the kind that this auth mode takes in Claude for Foundation Models, the beta Swift package for Apple's Foundation Models framework (OS 27 betas):

```swift
ClaudeLanguageModel(name: .sonnet5, auth: .apiKey("YOUR_API_KEY"))
```

Treat `.apiKey` as development-only. Before release, move to App Attest (`.appAttest`), where each installation proves it is a genuine build and receives a short-lived token, or to a proxy on your own back end (`.proxied`). With either option, the app ships no key.